**Engineer's Notebook: Preparing a File-Editing Agent's Eval**

*Illustrative notes from the pre-round checks of `/claude-api hillclimb`, the workflow for improving a Claude-powered app against a fixed eval.*

**Morning.** The agent should read a style guide file, save project conventions to a memory store, and call a formatter tool. The score depends on all three mechanisms. I won't trust any score until a one-off probe shows each of them taking effect end-to-end.

**Memory store.** I wrote a marker value and read it back through the same path the eval uses. The value came back intact.

**Formatter tool.** I looked for it in the agent's tool list under the eval setup, and it was missing. Last week's results looked as though the formatter did nothing, and I had nearly concluded that the model couldn't use it. The wiring was at fault. A result like that calls for a wiring check first.

**Afternoon.** Next were the graders that our gates depend on, meaning the graders whose verdicts decide whether a change passes. Each gets two questions. Does it read the artifact that the agent actually writes? Can anything outside the fixture, the controlled setup for a case, flip its verdict?

- Grader A reads the agent's edited file and nothing else, so it passes.
- Grader B inspects the state of the host repo, so it fails.
- Grader C passes whenever a pre-seeded file exists, so it fails too.
- No grader consults the wall clock, another outside input that can flip a verdict.

B and C escape the fixture, which means they measure the environment and say nothing about the agent. Both need repair before round 1.